**Q: My understanding is that the buying and selling playbooks in the commercial-legal plugin cover the same topics. Is that so?**

Yes, the structure is identical. In the practice profile that the cold-start interview writes for the commercial-legal plugin (Anthropic's claude-for-legal GitHub repository), the sales-side playbook applies when the company is the vendor and the purchasing-side playbook applies when it is the customer. Each has six headings:

- Limitation of liability
- Indemnification
- Data protection
- Term and termination
- Governing law and venue
- The one thing

What differs is the content under those headings. The template says the purchasing side is "Calibrated for purchasing — what we accept from vendors, not what we offer customers." A purchasing-side indemnification entry therefore records the terms your team will take from a supplier.